An always-on worker is one of two ways that a self-hosted sandbox worker for Claude Managed Agents (beta) can claim work. It is a long-running process that polls the queue continuously. Every request it makes is outbound HTTPS, which means you don't expose an endpoint to Anthropic. The other way is a webhook-triggered worker.